**Appending `response.content` in a Python tool loop**

Appending `response.content` as an assistant message is how a Python agent on the Claude API preserves thinking blocks, the blocks that hold Claude's reasoning. The entire response goes into the `messages` history in one piece, so nothing in it is altered. It must be added ahead of the user message that holds the tool results (`results` below is the list of `tool_result` blocks):

```python
messages.append({"role": "assistant", "content": response.content})
messages.append({"role": "user", "content": results})
```

Edited or rebuilt thinking blocks would cause a 400 error.